**What the Publish to PyPI workflow runs**

The manual release workflow of the Claude Agent SDK for Python, listed in GitHub Actions as Publish to PyPI, begins with testing. It runs the full test suite on Python 3.10–3.13 together with lint checks. On success, it calls the reusable workflow `build-and-publish.yml`, which checks the version and then builds, publishes, pushes, tags, and creates a GitHub Release.